A vineyard's frost-alert assistant has fetched a temperature because Claude asked for it. The developer now holds the text "15 degrees" and needs to hand it back so that Claude knows which request it answers.

On the Claude Messages API, the output travels in a `tool_result` block inside a `user` message. Claude's call arrived as a `tool_use` block with a unique `id`. Copy that value into `tool_use_id`, and put the tool's output in `content`:

```json
{
  "role": "user",
  "content": [
    {
      "type": "tool_result",
      "tool_use_id": "toolu_01A09q90qw90lq917835lq9",
      "content": "15 degrees"
    }
  ]
}
```

This message follows an `assistant` message containing Claude's response `content`, unchanged. If Claude asked about three vineyard plots in one response, the `user` message would hold three `tool_result` blocks, each with the `id` of the `tool_use` block it answers.